**Writing the first version of an eval**

An eval, a reusable check on whether a Claude skill did a good job, should be drafted first by the person who uses the skill. The Claude Academy course AI Fluency for Scientists (beta) gives the reason: that person knows what good looks like in their own work. A starting draft can be three attributes of a good output, each followed by a line saying what passing looks like. Claude is brought in afterward to sharpen it.